**Worked example: a task tracker on a Claude profile**

Mara has an Ultra plan, on which Claude profiles are in beta and adding artifacts is available. She built a task tracker artifact that saves data, and she adds it to her profile, which is still private.

The private setting doesn't cover the tracker. Adding an artifact makes that artifact public, so other people can open it, make their own copy, and add the copy to their own profiles. A copy may say it's based on hers, and it may remain after she removes the tracker.

Her saved tasks are visible too. Anyone signed in to Claude can see the tracker's shared data as it is now, which may include data the page doesn't show. Mara therefore checks the data before adding the tracker and again each time she saves more. People who aren't signed in don't see it, and a copy starts with no saved data.

Visitors can only look: they can't add, change, or delete tasks. Editors she invites can, their additions can show on her profile, and they can invite other Editors. Shared cursors, multiplayer, and other live features don't work for visitors, and Mara can't see who is visiting.

Later she redesigns the tracker's layout. Visitors keep seeing the earlier version until she clicks "Update to latest version" in Share and the update passes the same safety and policy check. Had she edited an artifact made from a template, like a deck or design, it would come off her profile and stay off until the update passed.